**Since our Claude keys only work from the office network now, can we stop caring about how long they live?**

Keep caring about it. The beta IP allowlist controls where an API key works and puts no limit on how long it keeps working. In a Claude Platform organization, two options address lifetime: set a short key expiration, or move to Workload Identity Federation, which uses short-lived tokens instead of keys. Either step is safer than allowlisting alone.

Claude Enterprise differs on this point. In a Claude Enterprise organization, an Enterprise Admin API key doesn't expire, and turning on the allowlist doesn't change that.